A platform's trial requests count as its customer's requests when they include that customer's user profile ID, since Anthropic attributes them accordingly. For that reason the prompts should contain only harmless content. These requests go through the Claude Platform workspace with Enterprise Frontier Safeguards (EFS) on, and they apply where the platform holds the bucket. The exercise is how the platform verifies its EFS setup, a task it finishes for its first customer before real requests begin.